**Which sign-in ends when a Claude for Government member goes over the limit**

Six active sign-ins in each Claude app became the allowance for a Claude for Government member, replacing a pool of three that all the Claude apps shared. Under the newer rule, a seventh sign-in to the same app signs out whichever existing sign-in is nearest its expiry. Age stopped being the deciding factor, since the earlier rule had dropped the oldest sign-in. Both changes to the active app sign-in limit arrived in release 2026.09.04.1.